**I've been writing my own slash commands for Claude Code. Am I right that a command can specify a model, and that @-mentions work in its arguments?**

You are right on both points. Support for specifying a model in slash commands was added in Claude Code 1.0.57, and support for @-mentions in slash command arguments was added in 1.0.70. A third, earlier addition applies to commands you write yourself: Claude Code 1.0.54 added `argument-hint` to the frontmatter of custom slash commands. Taken by version, slash commands gained `argument-hint` in 1.0.54, model selection in 1.0.57 and @-mentions in arguments in 1.0.70.